The writing-speed note is a short piece of text that the Claude API adds to the system prompt of requests to Claude Opus 5.6. It tells the model approximately how fast it writes, and Claude Opus 5.6 uses that figure to produce rough time estimates. Because the note is part of what the model reads, Claude Opus 5.6 might mention its speed in a response or repeat the note itself.